An alarm on Jonas's phone goes off each morning to remind him to open Claude and start his team's status roundup. He is an engineering manager, he already wrote a Skill (an instruction file for a repeatable task) that builds the roundup from Jira and Slack, and on busy days he still forgets to run it.

Scheduled tasks in Claude Cowork replace the alarm. A scheduled task runs a prompt at a set time, with access to everything the user has connected, so his Jira and Slack connectors are available to it. A Skill he has written can run every weekday at 9am without him starting it. To set one up, Jonas asks Claude in any conversation, for example: "Run my status roundup skill every weekday at 9am."